**Why does validate_repository reject my GitHub link with a 400?**

*I pasted the URL of our plugin marketplace's branch page into the Plugins API validator and got a 400. It's a public repo, so what's wrong?*

The branch page is the problem. In the Plugins API (Claude Enterprise organizations only), `POST /v1/organizations/plugin_marketplaces/validate_repository` needs `repository_url` shaped as `https://github.com/{owner}/{repo}`. A trailing `.git` is fine. A longer path like `/tree/main`, a different host, or a port other than 443 or 80 is refused. Pass the branch in `ref`, as in this Python SDK call:

```python
client = anthropic.Anthropic()

report = client.organization.plugin_marketplaces.validate_repository(
    repository_url="https://github.com/example-org/claude-plugins",
    ref="main",
)
```

You also get `400` when the URL is absent, runs past 2,048 characters or embeds credentials, when the body isn't a JSON object, or when it holds any additional field.